Newly made Primary Owner of an accounting firm's Claude Enterprise organization, Wei Ling is reviewing its settings. She has read that Anthropic sends members feature news and tips by default, yet the switch for those emails is off, and none of the other Owners changed it.

The switch is **Email updates from Anthropic**, found under **Anthropic support and updates** (in some organizations, **Anthropic updates**). It is on by default, but it may already be off if the organization asked Anthropic to stop emailing its members before the setting existed. An earlier request from the firm would explain what she sees.

Wei Ling can turn it on or leave it off. To resume the emails, she turns the switch on, with nothing to confirm; the switch shows as on right away, though the change can take longer. While it stays off, members cannot restart these emails on their own.